One or two sample answers is what many developers put in a prompt for Claude. A set of 20+ varied, high-quality examples can perform better, and it can sit alongside long lists of procedures and instructions that shape the responses. Because this material is reused across requests, it can be stored as a prompt prefix. Prompt caching, turned on with `cache_control` in the Messages API, is the Claude Platform feature intended for such detailed instruction sets.